**Low effort for easy turns, `max` for hard ones**

An assistant that raises effort for difficult questions and lowers it for simple ones can't keep thinking off on Claude models that limit effort in that state. Both the top levels (`xhigh`, `max`) and any change between turns return a 400 error there. Thinking has to be on, and the error's phrase "enable thinking" shouldn't be read as the type `"enabled"`, which these models refuse. Two requests work: one with no `thinking` field, and one with `thinking: {"type": "adaptive"}`.